**Our postdoc shared a Claude Science pipeline skill with me. I figure it's a frozen copy, and that it'll run on my own machine as is. Correct?**

Both assumptions are off. A skill is a saved pipeline that lets lab members run the same steps on their own data. Once you turn on a skill that a teammate shared with you, you can ask Claude to run it, and you get the author's updates.

Running it on your own compute takes an additional step: you need a copy of the skill's scripts on that machine. Turning the skill on isn't enough for that.

Skill sharing needs a Team or Enterprise plan. The author adds teammates by opening the skill's menu at https://claude.ai/customize/skills/yours and selecting **Share**.